**The Structure of the Claude Marketplace**

The Claude Marketplace, found at claude.com/marketplace, is organized around three things a team can do with Claude: add, buy and scale. Each verb leads to a different kind of offering.

*Add plugins.* A plugin connects a team's apps, data and tools to Claude. The marketplace presents this category as the place to add the apps, data and tools that teams use every day.

*Buy agents and products.* This category sells software that Anthropic's partners have built and that Claude powers. It includes legal, finance and engineering tools. Purchases of these tools can count toward a customer's existing Anthropic commitment.

*Scale with service partners.* The third category supplies people instead of software. It offers certified experts, namely consulting partners and system integrators drawn from the Claude Partner Network. They help an organization build its AI strategy, and they help it implement and scale Claude.

The three categories differ in what the customer ends up with. A plugin gives Claude a connection to the team's apps, data or tools, a partner product is Claude-powered software that the team purchases, and a service partner is an outside expert brought in to help with adoption.

Companies on the supply side meet the same three-part layout. Under the heading "Bring it to the Claude Marketplace," they are invited to publish a plugin, list an agent or product, or join the partner network. Those three routes line up with the add, buy and scale categories that customers browse.